After lowering the output cap on a greeting-card verse writer to 1,024 tokens, a .NET developer noticed that slow calls to Claude were being abandoned well before the ten minutes she had planned for. She wants this one call to have a deadline that she picks herself.

The cause is the default timeout in the Anthropic C# SDK. Non-streaming requests normally time out after 10 minutes, but when `MaxTokens` is below 20,000 the default is shorter, down to 30 seconds. `WithOptions` gives a single call its own `Timeout` and leaves the original client unchanged:

```csharp
using System;

var message = await client
    .WithOptions(options =>
        options with { Timeout = TimeSpan.FromSeconds(42) }
    )
    .Messages.Create(parameters);
```

With `parameters` as the verse request's `MessageCreateParams`, this call now has a 42-second timeout in place of the shortened default.